You may find no recorded value to restore when it is time to resume idle cleanup after a Docker Compose rollback of self-hosted Claude Managed Agents. That happens when `.env` had no limit of its own and you inserted a line with `0` just to stop deletions. In that case, first copy the `/workspace` files that matter, since sessions beyond the limit can lose theirs minutes after the change applies. Then remove the `CMA_SANDBOX_WORKSPACE_KEEP` line from the running release's `.env` altogether.